`claude purge`, the Claude Code command for clearing local data, can't prompt you when certain pairs of its standard streams are piped or redirected. It has one message for each pair:

- `Claude Code can't show a prompt here: stdout and stderr are both piped or redirected`
- `Claude Code can't prompt here: stdin and stdout are both piped or redirected`

The first covers the two output streams, and the second covers input together with standard output. The stream names in the message show which pipes or redirections blocked the prompt.